**Saw "CloudWatch Omni" mentioned next to Claude tracing. What is its role there?**

Amazon CloudWatch Omni is one of the 19 partner platforms that receive Claude's OpenTelemetry traces, which record Messages API requests, tool uses and Claude Managed Agents sessions. Its stated purpose is to help you build, observe, evaluate and optimize your agents.

Traces come from two places. With SDK tracing, you install the Anthropic SDK and register a tracer provider in code. With API tracing, someone with Admin permission adds a destination in the Claude Console or through the Admin API. API tracing is supported on the Claude API, Claude Platform on AWS and Claude Models on Google Cloud (Anthropic managed), and it captures Managed Agents turns, which SDK tracing alone does not.